Billing basis, stated for every cell (model and effort pairing) in a Claude cost search, records how tokens were turned into a cost. It matters because an eval harness's ledger may count cache reads and writes differently from the Claude API, which bills exact token counts from the cache breakpoints. The same run can show materially different costs under different accountings. Before quoting an absolute cost, check how the ledger prices cache reads and cache writes.